**Q: What does "AI dust" mean in the monday.com story?**

"AI dust" is how Orly Stern Izhaki, VP of Product, AI Works Platform at monday.com, described the company's early AI features. In an August 2026 claude.com article, Izhaki said the company had been "sprinkling automations onto existing workflows without embedding them within or changing the product’s fundamental value proposition." According to Izhaki, those features helped users summarize text and categorize information, but they weren't creating sustained usage patterns. The article reports that adoption was strong and generated excitement, yet the team soon hit a ceiling.